**Q: Do I have to wait for my OAuth app's approval before submitting connectors for the Continue with Claude dialog?**

Not always. Usually you request the connector review once the app is **Active**, but in the Sign in with Claude beta the Claude Console might display **Include your connectors** when you publish the app for review.

If it does, select up to 10 connectors whose servers use this app's client ID before you submit. The Console submits them right after the app. Anthropic can then turn on the **Continue with Claude** dialog box as soon as it approves the app, so include connectors only if you can show the sign-in button to everyone at that point.